A plant manager decides the production day should start an hour earlier and wonders whether tonight's unattended report could simply update the plant's stored setup while it runs.

It can't. The morning-plant-pulse skill, the overnight reporting chain in Anthropic's Claude for Manufacturing plugin, reads the production-day range from the `## Plant context` block and says which range it used, but it never touches that block. The reason is practical: changing `## Plant context` takes two turns of conversation and an approval, and during an unattended run nobody is present to give one. Until the block is changed through those two turns and that approval, the overnight run keeps working from what the block already says.